Request-building code, read together with the agent loop, exposes structural facts about a Claude API application's latency that no log records. It shows what each call sends and whether that content is cached. Reading it is unbilled, and for facts of this kind it is the only source available. A latency investigation that stops at timestamps therefore misses information that only the code can supply.